**Do I have to open a separate connection per thread to catch tool calls from a Claude Managed Agents workflow? There could be dozens of threads.**

One connection is enough. A workflow run's agents work in session threads that the server creates, and their tool calls and tool confirmations all arrive on the session's primary stream. The event's `session_thread_id` tells you which thread is asking.

To answer, pass the event's `id` as `custom_tool_use_id` in a `user.custom_tool_result`, or as `tool_use_id` in a `user.tool_confirmation`. Java spells these `customToolUseId` and `toolUseId`, while C# and Go use `CustomToolUseID` and `ToolUseID`.

Send every tool result in a request of its own. When the server refuses one event in a request, it refuses the whole request. Claude Managed Agents is in beta.